**Design note: sorting a marketing team's requests between Claude Projects and Skills**

A marketing team listed six things that it wants from the Claude apps. This note assigns each one to a Project, which is a hub of knowledge that Claude consults, or to a Skill, which is a folder of instructions, scripts and resources encoding how Claude should perform a task.

**Assigned to Skills**

The test applied was whether the request describes a process. Skills are at their best with workflows that repeat, tasks that have multiple steps and methods that must stay consistent. Three requests passed:

- Process guidelines, a category that covers brand guidelines as well as legal ones
- Blog drafting
- PDF creation

PDF creation is already among the Anthropic Skills, which Anthropic creates and maintains and which Claude invokes automatically when relevant. The guidelines and the blog drafting method reflect the team's own ways of working, so they become custom Skills. A custom Skill that one person uploads is not visible to colleagues until it is shared.

**Assigned to Projects**

The other three requests depend on stored knowledge that Claude references, and each is a typical Project use:

- A customer hub
- A research buddy
- A feedback generator

Files uploaded to each of these Projects inform every conversation within that Project.

**Prerequisite**

All plans include Skills, provided that Code execution and file creation is enabled. On Team plans the feature is on by default at the organization level.